**The ownerReference on cma-dispatcher's nonce Secrets**

An ownerReference ties each nonce Secret that Anthropic's `cma-dispatcher` creates to its Sandbox. These Secrets exist on the direct path (`-claim-mode direct`), where each holds the per-sandbox nonce that a CMA session's pod presents to the dispatcher. The Secret is garbage-collected through that ownerReference. The dispatcher does not remove it, because `create` is its only Secrets verb and it has no permission to delete one.